Total income, total expenses and net profit are the three numbers that the tax-season-organizer skill in Anthropic's small-business plugin needs from Xero in quarterly mode, the same three that its QuickBooks path captures. They cover the year to date, starting January 1 and ending on the final day of the latest completed quarter. Claude is told to get them by calling `get_profit_and_loss`. Ahead of a first live run, the skill's guide asks for confirmation of this and every other tool name in the Xero quarterly instructions.